**`invited_at` and `expires_at` on an invite**

`invited_at` and `expires_at` are timestamp fields in the invite object returned by the Claude API's Create Invite endpoint, POST `/v1/organizations/invites`. `invited_at` says when the invite was created and `expires_at` says when it expires. Each is an RFC 3339 datetime string, as in Anthropic's example response:

```json
"invited_at": "2024-10-30T23:58:27.427722Z",
"expires_at": "2024-11-20T23:58:27.427722Z"
```

A third timestamp, `accepted_at`, uses the same RFC 3339 format for the time of acceptance and can be null.